Anthropic's "Zero Trust for AI Agents" guide gives concrete instructions for validating the integrity of agent memory. Validation should run at every retrieval, not only when content is stored. Each memory element should carry a tag recording its source and the conditions under which it was added. The cryptographic hashes used to detect modification belong in tamper-resistant logs kept apart from the memory content. If a check fails, the guide says to reject the suspect context and alert security teams.